A real-estate listing generator in Python can already fetch its identity token from the Idira Secure Workload Access (SWA) Agent. The developer now wants the Claude client to use that fetch function with no token file involved.

The Anthropic Python SDK handles this through Workload Identity Federation. `WorkloadIdentityCredentials` takes a token provider, a function returning the JWT-SVID (SWA's short-lived identity JWT), plus four IDs read from environment variables:

```python
import os
import anthropic
from anthropic import WorkloadIdentityCredentials
from spiffe import JwtSource  # pip install spiffe

jwt_source = JwtSource()  # uses SPIFFE_ENDPOINT_SOCKET


def fetch_jwt_svid() -> str:
    return jwt_source.fetch_svid(audience={"https://api.anthropic.com"}).token


client = anthropic.Anthropic(
    credentials=WorkloadIdentityCredentials(
        identity_token_provider=fetch_jwt_svid,
        federation_rule_id=os.environ["ANTHROPIC_FEDERATION_RULE_ID"],
        organization_id=os.environ["ANTHROPIC_ORGANIZATION_ID"],
        service_account_id=os.environ["ANTHROPIC_SERVICE_ACCOUNT_ID"],
        workspace_id=os.environ.get("ANTHROPIC_WORKSPACE_ID"),
    ),
)
```

Pass the function itself and not its result, because the SDK invokes it each time a new access token is needed. The federation rule named by `ANTHROPIC_FEDERATION_RULE_ID` has to match the generator's own SPIFFE ID.